# Integration connections in the Compliance API activity feed

The Compliance API lists what happened in an organization through `GET /v1/compliance/activities`. Two activity types in that feed describe integrations: `integration_user_connected` is recorded when a user connects to an integration, and `integration_user_disconnected` is recorded when a user disconnects from one.

## Which integration was involved

The `integration_type` field on both activities names the kind of integration. Example values are "github", "gdrive", "slack" and "mcp", the last of which stands for a remote MCP (Model Context Protocol) server. The field is optional and nullable, so it can be missing or null.

The value "mcp" gives only the category. To tell one remote MCP server from another, both activities offer two more optional fields when the integration is a remote MCP server: `mcp_server_id` holds the server's ID, and `mcp_server_name` holds its display name.

## How the sign-in was completed

The connection activity alone has `token_vault_connect_mode`, an optional field that says how a token vault credential sign-in was completed.

| Value | Where the user signed in |
|---|---|
| "authorization_server" | At an authorization server provided by an administrator |
| "mcp_server" | At a tool server that the organization has not registered as a connector |

No such field exists on `integration_user_disconnected`.

## Fields shared with other activities

Like `UserLoggedOut`, `MagicLinkLoginSucceeded` and other objects from this endpoint, `IntegrationUserConnected` and `IntegrationUserDisconnected` have a `type` and a required `actor`, which takes a form such as `APIActor`, `UserActor` or `UnauthenticatedUserActor`. The `id` and `created_at` fields are optional, and `organization_id` and `organization_uuid` are optional and nullable.